# Worked example: classifying three workspaces

Where a Claude workspace's safety data ends up tells you a lot about which arrangement it is on. The data in question is Sealed Safety Data: prompts, responses and model reasoning, encrypted in Anthropic's format. Flagged cases from automated safety monitoring are called Safety Cases.

**Workspace A** uses Claude's most capable models and its own encryption key, and the customer's team reviews Safety Cases. Its Sealed Safety Data is in Anthropic-managed storage.

This is Anthropic managed, the default. The key and the reviewers can mislead. Anthropic managed allows your key or an Anthropic-managed key, and review by your team or a small, specialized team at Anthropic, with Enterprise Data Controls covering both choices. Storage decides the matter: Anthropic holds encrypted copies of the prompts and responses, so the workspace is not on Enterprise Frontier Safeguards (EFS).

**Workspace B** also uses the most capable models. It encrypts with an Anthropic-managed key, its Sealed Safety Data goes to a bucket in the customer's cloud account, and the customer's team reviews Safety Cases.

This is EFS, the beta Zero Data Retention (ZDR) offering for eligible organizations. EFS recommends your own key but accepts an Anthropic-managed one. As in Workspace A, Anthropic runs the automated monitoring. Here, though, Anthropic Human Review is always off.

**Workspace C** has limited model and capability access. No automated safety monitoring checks its traffic, and Sealed Safety Data is not retained anywhere.

This is Legacy ZDR. It differs from EFS on all three counts, since EFS offers the most capable models, monitors traffic and keeps the data in the customer's bucket.